Margaret, a museum educator, writes prompts for Claude the way she writes grant applications. One begins, "In consideration of our pedagogical commitments to younger visitors, some engagement with the fossil exhibit might prove valuable." The actual request, a short quiz, appears only in the last sentence.

What her prompt lacks is clarity, as Anthropic's "Building with the Claude API" course defines it. Being "clear" in a prompt to Claude has three parts: use simple language that anyone can understand, state exactly what you want without beating around the bush, and lead with a straightforward statement of Claude's task. Margaret's draft misses all three, since the wording is ornate, the wish is only hinted at and the task comes last. A clear version opens with "Create a five-question quiz about fossils for ten-year-old museum visitors," and the background follows.